**Do I have to list every file each time I run `ant apply`?**

*Syncing Managed Agents files with the `ant` CLI. What's the sensible order from first look to routine updates?*

File names matter at the start, and later runs can drop them. There are three forms (`ant` 2.18.0 or later):

```sh
ant apply --dry-run -v agents/summarizer.md environments/cloud.yaml
ant apply agents/summarizer.md environments/cloud.yaml
ant apply
```

The first prints the plan with every field and changes nothing. The second prints the plan and asks (y)es / (n)o / (d)etails. That prompt needs a terminal; without one, the command prints the plan and exits unless `--yes` is passed. The third, with no arguments, reconciles every file that `claude-lock.json`, the record of resource IDs, already tracks.